**Q: I've been reading through how the `claude-for-msft-365-install` setup command is written, and I'm curious: why does it have Claude collect things like a Client ID through ordinary chat instead of a question prompt?**

The reason is the shape of the data. `/claude-for-msft-365-install:setup` tells Claude not to use the AskUserQuestion tool for values such as IDs, URLs or secrets pasted back from a console, because that tool is a choice picker and the admin is holding a string. Claude is told to say something like "paste the Client ID when you have it" and read the value from the admin's next message. AskUserQuestion is reserved for the actual branch points, such as gateway vs Vertex, or per-user vs org-wide.